**Two assumptions to drop when moving MCP setup to Bedrock**

A developer used to Claude Managed Agents (beta) on the Claude API expects to identify each Model Context Protocol (MCP) server by its URL and expects the `always_ask` default, which asks the user before every MCP tool call. Neither expectation carries over to Amazon Bedrock. The default permission policy differs on that platform, and server URLs are replaced by AgentCore Gateways.